At most one alternative may be filled in when a Claude API request value has several possible forms, and the Anthropic Go SDK serializes whichever is non-zero. The alternatives are struct fields whose names start with `Of`. A bash tool entry therefore uses `OfBashTool20250124` and nothing else on `anthropic.ToolUnionParam`, the request union for tools.

```go
tools := []anthropic.ToolUnionParam{{
	OfBashTool20250124: &anthropic.ToolBash20250124Param{
		Type: "bash_20250124",
		Name: "bash",
	},
}}
```